**Q: I'm new to managing Claude Desktop. In Code, Claude's edits to one of our allowed folders are being refused. How do I let it write there?**

Look at that folder's `mode` in `allowedWorkspaceFolders`, the managed configuration key that lists workspace folders. Claude Desktop v18.19841.1 (2026-12-01) changed how the value `ro` is treated. On a computer that has Claude Code managed settings, or on a Linux or macOS SSH host that has them, the app refuses changes by Claude's file tools in Code to a folder whose `mode` is `ro`.

If you want Claude to edit the folder, set its `mode` to `rw`. Leave `ro` on folders where those changes should be refused.